**The docs fetch failed, so I got details from the claude-api skill's local files. How fresh are they?**

*Working on a flaky connection. My coding agent couldn't reach the Claude docs and answered from the skill's TypeScript files. I assumed those are always current.*

They are cached content, and they may be outdated. When a live fetch fails because of network issues or a changed URL, the skill's fallback is to use its language-specific files, note their cache date, and tell you that the data may be outdated.

For current information, check platform.claude.com or the Anthropic SDK repositories on GitHub directly. The TypeScript one is `https://github.com/anthropics/anthropic-sdk-typescript`. Once your connection is back, verify there anything you took from the cached files.